**Design note: an eval for a model migration**

*Goal.* Decide whether an application on the Claude API should move from its incumbent model, the one in use today, to a successor.

*Rejected: gold answers from the incumbent.* Collecting the incumbent's outputs and scoring both models on similarity to them would settle the result in advance. The incumbent wins by construction, and the successor loses points for each difference in style. Migration is where model-derived gold does the most damage, and the rule is absolute: when A is compared with B, A's outputs never serve as gold.

*Provenance tags.* The origin of the expected answers is recorded as a tag: human-written, human-verified, or a model's outputs together with the name of that model. The tag matters because matching a model-written reference measures imitation of that model, which is different from correctness.

*Scoring where references are model-written.* For references from a model outside the comparison, the design favours a rubric or a pairwise judge over reference similarity. The alternative is for a human to verify a sample of those references before they are used.

*Baseline control.* A no-op or majority-class baseline runs on the same cases. It solves nothing, so a score well above chance would reveal annotation artifacts, which are surface cues like keywords, option order or question length. In that event the eval is partly measuring those cues, and the comparison between the two models is affected as well.